**Briefing for IT and admins: Claude auto-connect**

Anthropic announced in the Claude changelog that Claude auto-connect became generally available on eligible Team and Enterprise plans. The entry is addressed to IT departments and administrators, since an admin has to turn the feature on before members get anything from it.

*What members experience.* Auto-connect changes how a member's first use of a supported connected app goes. After an admin has enabled it, a member who already has an account in that app is connected the first time they use it. The match between the member and the account is made by email address. The member sees no sign-in screen and goes through no consent step.

*What Claude verifies.* The check behind an automatic connection is narrow. Claude confirms organization membership, meaning that the person belongs to the Claude organization, and it confirms nothing else. Three things are outside the check:

- SSO (single sign-on)
- MFA (multi-factor authentication)
- the sign-in rules of the connector itself

*How the two points fit together.* With auto-connect on, a member of the organization whose email matches an account in the supported app is connected without a sign-in prompt, and Claude does not test whether that member has satisfied SSO, MFA or the connector's own sign-in rules. An admin evaluating the feature on an eligible Team or Enterprise plan should read the missing sign-in screen and the membership-only check together.